# Assigning People in the Zoom Contact Center API: Four Endpoints Compared

The Zoom Contact Center API assigns agents, supervisors and teams to queues, and users to regions. All four assignments use POST, but the operations around them differ. The table follows the endpoint inventory in the partner-built Zoom plugin (anthropics/knowledge-work-plugins) and shows operation IDs, the names that Zoom's OpenAPI document gives each call.

| Assignment | Collection path | GET | POST | Remove one (DELETE) |
|---|---|---|---|---|
| Queue agents | `/contact_center/queues/{queueId}/agents` | `getQueueAgents` | `assignQueueAgents` | `deleteQueueAgent` |
| Queue supervisors | `/contact_center/queues/{queueId}/supervisors` | `getQueueSupervisors` | `assignQueueSupervisors` | `deleteQueueSupervisor` |
| Queue teams | `/contact_center/queues/{queueId}/teams` | none listed | `assignQueueTeams` | `deleteQueueTeam` |
| Region users | `/contact_center/regions/{regionId}/users` | `ListRegion'sUsers` | `AssignUsersToARegion` | none listed |

Agents and supervisors are both addressed by `{userId}` when handled singly, at `/contact_center/queues/{queueId}/agents/{userId}` and `/contact_center/queues/{queueId}/supervisors/{userId}`. Only the agent path also accepts PATCH, which updates a queue agent through `updateQueueAgent`. A supervisor can be listed, assigned and unassigned.

Teams stand apart because they can be unassigned in two ways. DELETE `/contact_center/queues/{queueId}/teams/{teamId}` unassigns a single team, while DELETE on the collection path `/contact_center/queues/{queueId}/teams` (`batchDeleteQueueTeams`) unassigns multiple teams in the queue.

Region membership has the fewest operations among the four. Under the Regions tag, a GET request lists a region's users and a POST request to the same path assigns users to that region.